**Counting levels and spotting look-alike paths before upload**

`my-plugin/skills/triage/SKILL.md` is four levels deep, because the wrapping folder and the file name both count, and 12 is the maximum. The wrapper also counts toward the 472-character path cap; file names alone stop at 255. `Notes.md` beside `notes.md` is a conflict, as is any pair differing only in Unicode normalization or trailing dots and spaces. Absolute paths, `..`, and characters beyond letters, digits, spaces, and `_ . - / ( ) ,` are refused. These are the path rules for plugin and version uploads in the Claude Enterprise Plugins API.